Copy-pasting few-shot examples from an eval's golden set of reference answers commonly puts the expected answer in front of the model under test. The same exposure can happen through the prompt itself, the system message, a tool description or a file that an agent is able to read, and a near-paraphrase counts as well as the exact answer. Exposure by any of these routes is label leakage.